**Test connection should verify my Google Cloud login whichever auth method I choose, right? It just tells me it doesn't test this credential kind.**

It only reaches Google Cloud for one kind. In Claude Desktop on 3P with the **Vertex AI** provider (Google Cloud's Agent Platform), **Test connection** sends a short test request when **Credential kind** is **Cloud vendor profile**, the service-account key option. That request goes to a model from your **Model list** through the app's Claude Code runtime.

With any other credential kind, no test request goes to Google Cloud. A failing credential helper has its error named in the result; otherwise you get the message you saw. To verify those setups, apply the changes, restart the app, sign in if needed, and send a message. Earlier releases send no test request for any credential kind.